`requires_action` is a stop reason type carried by a `session.status_idle` event in Claude Managed Agents, read in PHP as `$event->stopReason->type`. It means the session is waiting on your application. A loop tailing the stream keeps going in that case and answers each paused call at that call's own event. Any other stop reason on an idle event ends the loop, after which the stream is closed.

```php
// $stream was opened with streamStream()
foreach ($stream as $event) {
    // handle events and answer paused calls here
    if ($event->type === 'session.status_idle' && $event->stopReason->type !== 'requires_action') {
        break;
    }
}
$stream->close();
```